A manufacturer's developer matches files from claude.ai chats against the company's document store by checksum and size. Several Word specifications never match, and his parser rejects them even though their declared type says Word.

In the Compliance API for Claude Enterprise, `size_bytes` and `md5` describe the content that claude.ai stored. That can differ from the uploaded file: some chat documents are stored as extracted text, and images can be served as processed copies. A comparison against the originals can therefore fail.

The labels can also point to the upload's format. The file name and `mime_type` can still name the uploaded document's format, and so can the `Content-Type` header on the file content response. He should identify the format from the returned bytes before choosing a parser, and use `md5` and `size_bytes` as descriptions of the stored content.